**Q: Any tips for interrupting Opus 4.7 less in Claude Code? And how will I know when it's finished if I'm not watching?**

Anthropic advises cutting the number of required user interactions with Claude Opus 4.7 in Claude Code, because every user turn adds reasoning overhead. Its April 16, 2026 guidance names two ways to do that: batch your questions, and give the model the context it needs to keep moving. For knowing when work is finished, Anthropic suggests setting up notifications for completed tasks. Ask Claude to play a sound when it is done with a task, and it can create its own hook-based notifications.